"The saved file won't open," reports a tester of a screenwriting assistant. The developer looks at the export code and sees that it calls `GET /v1/files/{file_id}` and writes the response to disk as the script draft.

That call is GetFile in the Claude Files API, and it returns the file's metadata. The SDK method for it is named `retrieve_metadata`, which describes the result accurately. The file's content comes from a separate operation, DownloadFile, whose path ends in `/content`:

```http
GET /v1/files/{file_id}/content
x-api-key: <key>
anthropic-version: 2026-10-21
```

The fix is to point the export at this path and to keep GetFile for screens that only describe the file. Neither request needs a beta header, because the Files API is out of beta. The API key may also be sent as `Authorization: Bearer <key>`.